Kenji, an engineer at a logistics startup, has been asked to let drivers log in to the dispatch tool with their Claude accounts. He belongs to the company's Claude Console organization, but not as an administrator, and a sister company gets its Claude access through a cloud provider.

What he's building is Sign in with Claude, which is in beta, and two prerequisites apply. First, setup requires the Admin role in a Claude Console organization, so Kenji needs that role himself or must have a colleague who holds it do the setup. Second, organizations managed through a cloud provider can't create an app, so the sister company's organization can't be used for this. Once the right person is in an eligible organization, the work begins by creating an OAuth app in the Claude Console.